An integration might list Zoom Contact Center engagements, fetch one engagement, read that engagement's events, pull historical engagement log data, or retrieve historical Zoom Phone to Contact Center call journey data. In the Zoom plugin's `classic-scopes.md` reference, held in anthropics/knowledge-work-plugins, all five of those APIs are filed under the classic OAuth scope for viewing all contact center report information. Its name is `contact_center_report:read:admin`.